The close-month skill in Anthropic's small-business plugin limits what Claude may do with items flagged during reconciliation. Claude is told not to auto-fix a flagged item; it should show the gap, recommend the action and wait. A suspected duplicate must not be deleted without explicit confirmation, and Claude is to show both records side by side.